A developer at a company's legal department opens the short file that defines how new evidence gets added to an investigation. He wants to read how significant items are found and what a log entry looks like, but the file holds only four instructions and two examples.

The file is the `investigation-add` skill of the employment-legal plugin in Anthropic's anthropics/claude-for-legal repository, and it points elsewhere for the detail. Four things live in the `internal-investigation` reference skill: the detailed needle-finding process, the log entry format, the surface-ratio rules and the sources-checklist tracking. He should read `internal-investigation` to see any of them.

The same pointer directs Claude. The note in `investigation-add` ends with "load it before doing substantive work", and the skill's second instruction has Claude load `internal-investigation` and run Mode 2 (Add data).